**`OfMCPToolset` and `BetaMCPToolsetParam` (Go SDK, beta)**

`OfMCPToolset` is the member of `anthropic.BetaToolUnionParam` that adds an MCP toolset to a Claude API request using the beta MCP Connector. It points to a `BetaMCPToolsetParam` whose `MCPServerName` identifies a server declared in `MCPServers`. User messages in such a request are built in the Anthropic Go SDK with `NewBetaUserMessage` and `NewBetaTextBlock`.

```go
Tools: []anthropic.BetaToolUnionParam{
    {OfMCPToolset: &anthropic.BetaMCPToolsetParam{MCPServerName: "my-server"}},
},
Messages: []anthropic.BetaMessageParam{
    anthropic.NewBetaUserMessage(anthropic.NewBetaTextBlock("List my open tickets")),
},
```